**I'm reusing an older loop that assumes one tool call per Claude turn. It should carry over to the computer toolset unchanged, yes?**

It won't. With `computer_toolset_20260801`, a model such as `claude-opus-5-6` often returns several `tool_use` blocks in one response, which is called a batch action. A loop that reads only the first block leaves the others unanswered. The Claude API rejects any request in which a block of the batch has no `tool_result`, returning an `invalid_request_error`. The failure therefore appears on the call after the batch arrives.

Change the loop to iterate over every `tool_use` block in order and collect one `tool_result` per block into the next `user` message. Blocks skipped after a failed action need results as well.